**How do I define an agent in Claude Managed Agents from Python, and where should I spend my effort to get good reports out of it?**

An agent pairs a model with a system prompt and a set of tools. Create one with `client.beta.agents.create`:

```python
from anthropic import Anthropic

client = Anthropic()
agent = client.beta.agents.create(
    name="cookbook-data-analyst",
    model="claude-sonnet-5-5",
    system="You are a senior data analyst producing a publication-quality report.",
    tools=[
        {
            "type": "agent_toolset_20260401",
            "default_config": {
                "enabled": True,
                "permission_policy": {"type": "always_allow"},
            },
            "configs": [
                {"name": "web_search", "enabled": False},
                {"name": "web_fetch", "enabled": False},
            ],
        }
    ],
)
```

You can also pass an optional `metadata` dictionary. The Claude Cookbook data analyst example uses it to record which cookbook the agent came from, and it is safe to remove.

Put your effort into the `system` text. In that example, which runs `claude-sonnet-5-5`, most of the output quality comes from the system prompt. The full prompt asks for narrative structure, findings backed by specific figures, and a particular way of embedding plotly charts.